**Q: I'm new to agents. Does writing a sales proposal really need several of them? It seems like one agent with web search and file access could handle it.**

One agent could do it. The Claude Cookbook recipe "Multiagent: coordinate a specialist team" (published May 3, 2026), built on the Claude Managed Agents beta, acknowledges that a single agent with all the tools could write its sales proposal. It still splits the job among a researcher, a case-study picker and a pricing modeler, for three reasons:

- **Tool scoping:** the pricing modeler has only the rules file, so it can't fetch a competitor's list price online.
- **Context isolation:** the case studies that the picker reads stay out of the coordinator's context.
- **Sequencing:** the coordinator, which is the agent running the team, chooses the order and the hand-offs without doing specialist work.